**`academy_enrollment`: a sample record**

`academy_enrollment` is the `type` of each Claude Academy enrollment that the Admin API returns. It links one member to one course, and no member has two enrollments in the same course. Its timestamps are in UTC.

```json
{
  "type": "academy_enrollment",
  "id": "acen_01JABCDEFGHXYZ",
  "actor": {
    "type": "user_actor",
    "user_id": "user_01J3K4L5M6N7P8",
    "email_address": "sam@example.com"
  },
  "course_id": "acco_tk9do23ky8ac",
  "course_title": "Claude Code 101",
  "status": {
    "type": "in_progress"
  },
  "created_at": "2026-10-03T16:20:00Z",
  "updated_at": "2026-10-04T09:12:30.500000Z",
  "badge_issued_at": null
}
```

This example shows a course that the member hasn't completed.